A pottery studio's Python script tries to move its glaze-recipe agent's spending ceiling to five dollars by sending `"5.00"`, and the value is turned away.

Claude Managed Agents (beta) expresses a session budget in whole US cents, written as a string with no leading zeros. Decimal forms are rejected, and five dollars is `"500"`. On a session that already has a budget, the Python SDK changes the cap this way:

```python
updated_session = client.beta.sessions.update(
    session.id,
    budget={
        "type": "limit",
        "max_list_cost": {"amount": "500", "currency": "USD"},
    },
)
print(updated_session.budget.max_list_cost.amount)  # 500
```

The printed value is `500`, still in cents. The `type` is always `"limit"`, and `USD` is the only supported currency. The update succeeds only when $5 is strictly above the session's consumed list cost, its spend at public list rates. A session with no budget cannot gain one this way, because that request is rejected with a 400 error.